The cold-start-interview skill of the employment-legal plugin (Anthropic's claude-for-legal repository) asks "Who'll be using this plugin day to day?" and gives three choices. Option 1 is a lawyer or legal professional: an attorney, a paralegal, or legal ops working under attorney oversight. Option 2 is a non-lawyer with attorney access, such as a founder, business lead, contracts manager, HR or procurement, who has an in-house or outside attorney to consult. Option 3 is a non-lawyer without regular attorney access, handling matters alone.